**Q: I'm working out next year's tool budget and getting a bit lost. If we go with a Claude Team or Enterprise plan, do we need one subscription for the apps and another one for the terminal tool?**

One subscription covers both. A Team or Enterprise plan gives your members Claude on the web, in the desktop app and in the mobile apps, plus Claude Code, the command line tool that runs in the terminal. Claude Code is part of every Team seat and of the single Enterprise seat on new and self-serve Enterprise plans. The exception concerns older Enterprise plans, where a member needs a Chat + Claude Code seat or a Premium seat to use Claude Code.